**When cloud advice is too general**

A systems administrator at a regional logistics firm keeps asking Claude about her company's cloud setup, which runs on Azure. She wants help that goes further than broad recommendations that could apply to any environment, and she wonders whether an add-on exists for that.

The Claude plugin marketplace on claude.com lists a plugin named Azure that addresses this need. Its listing opens with the line "Transform Claude into an Azure expert." It explains that the plugin works by integrating two things: the Azure MCP server and a set of specialized Azure skills. The stated purpose of combining them is "to move beyond generic advice."

She can find the listing at https://claude.com/marketplace/plugins/azure, which also offers an install option. The description of Claude as an Azure expert is the listing's own claim about what the server and the skills provide together.